# FAQ: /ship with third-party providers, gateways, and feature flags

`/ship` is the Claude Code command that opens a pull request or merge request and then has Claude keep working on it. These answers cover local sessions in which it doesn't show up.

**I use a third-party provider. Is there a minimum version?**
Yes. On a third-party provider, `/ship` requires Claude Code v2.1.331 or later. The same minimum applies in a Claude apps gateway session.

**How do I update?**
Run `claude update` in your shell, quit, and start `claude` again. VS Code users update the extension and Desktop app users update the app, and both then start a new session.

**I updated and restarted, and `/ship` is still missing. Did the update fail?**
Not necessarily. A new feature can need a second start before it appears, so quit and start `claude` one more time.

**I use the Desktop app with a third-party provider, and the command is missing.**
With that pairing, `/ship` can be off. So can `/steward`, its companion command for pull requests that are already open. Use the Claude Code CLI to run them.

**I'm not on a third-party provider or a Claude apps gateway. Does feature-flag fetching matter?**
It does, because `/ship` can be missing from a session that skips feature-flag fetching. Unset any variable that turns fetching off. `DISABLE_TELEMETRY` is one such variable.